During an on-call shift, Diego has an Anthropic API request ID in his service's logs from a failed login by an automated job. He wants the matching audit record and a list of what the exchange touched.

The Claude Compliance API supports this lookup. A `platform_federated_authentication` activity from `GET /v1/compliance/activities` can carry `request_id`, the Anthropic API request identifier meant for correlation, with values like "req_01HXZ4K7M9P2QR5T8V6W3Y1N0B". It can also carry `resources`, an array of the resources involved in the exchange, where each item has a `type` for the kind of resource and an `id` for its identifier.

```python
if activity.get("request_id") == "req_01HXZ4K7M9P2QR5T8V6W3Y1N0B":
    for r in activity.get("resources", []):
        print(r["type"], r["id"])
```

Both fields are optional, so this Python snippet uses `get` for each.